**Troubleshooting: the Claude API bill rose after a model upgrade**

*Symptom.* A team replaced an older Claude model string with a newer one, expecting savings, and cost per completed task went up.

*The expectation was reasonable.* For a workload on a model a generation or two behind the current one in its tier, an upgrade is worth checking before any step-down, and it can be the cheapest lever available.

*Cause 1: the saving is not guaranteed.* On a coding benchmark, Claude Fable 5.2 at its default effort cost more per solved task than Claude Fable 5.1. On one research benchmark, Claude Fable 5.2 was cheaper per task but scored lower. Measure the upgrade on your own workload before counting on it.

*Cause 2: effort was never re-tuned.* In Anthropic's published runs, the cheapest upgrade was often the new model at a lower effort setting. Start at the new model's default and sweep effort again. Defaults and supported ranges vary by model, so a level hardcoded for the old model is a poor starting point.

*Cause 3: the migration was incomplete.* An upgrade made to save money is still a migration. Work through the new model's breaking changes, and repeat the prompt audit, which is the review of prompts, skills and tool descriptions.

*Cause 4: live conversations were switched.* A model change inside a running conversation starts the prompt cache cold. If the new model is unable to read the earlier model's thinking blocks, that reasoning is lost for the remaining turns. Apply the new model to new conversations only.

After fixing these, re-run the eval and read pass rate alongside cost per task.